**Q: My understanding is that Triple Whale built its data platform first and the Claude agents came later. Correct?**

A: Yes. Anthropic's case study on Triple Whale describes that order. The ecommerce company began with a consolidated data platform that uses proprietary pixel technology to capture comprehensive customer journey data. It then optimized that architecture for AI applications. With this foundation in place, Triple Whale was able to develop MOI AI, where MOI stands for Metrics, Optimization, and Intelligence. MOI AI in turn evolved into the suite of Claude-powered agents that Triple Whale offered at the time of the case study.